**Q: Does the Low Stock table in the StockPilot weekly report show every single item that has dropped under its reorder point? That's what I'd expect.**

It doesn't. The template in Anthropic's StockPilot weekly-report skill caps the Low Stock table at the top 15 SKUs by urgency. Urgency is measured by `days_cover`, the days of cover that current stock provides, and the lowest value goes first. The table draws only from SKUs below their reorder point and uses five columns:

```markdown
## Low Stock (below reorder point)
| SKU | On hand | Reorder pt | Days cover | Action |
...top 15 by urgency (lowest days_cover first)...
```

If more than 15 SKUs sit below their reorder point, those with the most days of cover are left off this table.